Passengers on a cruise line use a guest-services assistant for dinner bookings, and some ask how much motion-sickness medicine a child can take. The assistant calls Claude Opus 4.8 through the Claude API and was given no web search tool.

Adding the medication dosing block to the system prompt defines what happens next. This text from Anthropic ties a child's over-the-counter dose to the product label, and the version covering Claude Opus 4.8 includes:

```text
If web search is not available or Claude can't find the label, Claude doesn't give a number from memory and instead points the person to the label's dosing chart, a pharmacist, or the child's doctor.
```

Two conditions trigger the rule: having no search, or searching without finding the label. The parent is sent to the chart on the package, a pharmacist or the child's doctor. The blocks for Claude Haiku 5.5 and Claude Sonnet 5.6 carry the same sentence as this nine-model shared block.